Agent-as-tool, remote-agent and supervisor/sub-agent patterns in the Model Context Protocol (MCP) rely on Tasks, MCP's foundation for durable asynchronous execution, and on notifications that a task has completed. Ownership of that protocol surface sits with the MCP Tasks and Events Working Group. Its use cases and requirements for these patterns come from the Agents IG, which is also the group that evaluates agent-backed use cases and a possible Agents Extension.